**`allowedMcpServers` and upgrades from Claude Code v2.1.304 or earlier**

An `allowedMcpServers` allowlist may currently be blocking some servers defined in `managed-mcp.json`. Before users upgrade from Claude Code v2.1.304 or earlier, identify those servers. Then add them to `deniedMcpServers` in managed settings, or deploy a separate `managed-mcp.json` for each user group. Without that step, the servers load without notice:

* From v2.1.259: servers that use no `${VAR}` expansion.
* From v2.1.305: servers that use expansion only in `env`.